An engineer at a code-review tool company runs an internal telemetry gateway. To get Claude API traces into it, he is about to paste either the gateway's IP address or a full address ending in `/v1/traces`, copied from another service's configuration.

Neither form suits the **OTLP endpoint URL** field of a Claude API OpenTelemetry destination, the Console configuration that says where spans go. OTLP is the OpenTelemetry protocol, and this field takes the base HTTPS URL of the platform's OTLP/HTTP endpoint. The URL must use a hostname; an IP address is not accepted. A path prefix is fine:

```
https://gateway.example.com/otlp
```

He leaves off `/v1/traces`, because the API appends that path itself. With the base URL above, traces go to `https://gateway.example.com/otlp/v1/traces`, unless the optional **Traces endpoint URL** is set, in which case the API uses that URL.